Prompting is the way to shape how Claude Opus 5.6 behaves. An application written for Claude Opus 4.1, 4.5, or 4.6 may have relied on sampling settings in its Messages API calls for that purpose, and after the model ID changes to `claude-opus-5-6`, those calls can fail with status 400. Resetting the values to their defaults is not a reliable fix, because sending the fields at all can trigger the error. The fields to delete are `top_k`, `top_p`, and `temperature`.